**Q: On Haiku 4.5 I start the assistant's reply with `{` to get JSON back. Claude Haiku 5.5 throws a 400. What changed?**

That technique is assistant prefill, where the last entry in `messages` is a partial assistant reply, and Claude Haiku 5.5 rejects it with a 400. End `messages` with a user turn and use structured outputs to get the format you want.

Two other habits from Haiku 4.5 code also return a 400 on Claude Haiku 5.5, so check for them in the same pass. Non-default sampling parameters must be removed. `budget_tokens`, the token cap on thinking, gives way to adaptive thinking plus an effort level:

```json
"thinking": {"type": "adaptive"},
"output_config": {"effort": "medium"}
```